The Theme examples plugin can interact with other backdrop mods in Claude Code desktop. A session has one theme at a time, so on newer versions of Claude Code, clearing a theme clears whichever one stands, including a theme set by another plugin. With another backdrop mod installed, a fireworks show or a theme preview ends on a bare window until that mod sets its backdrop again.